The Claude Code security-guidance plugin reviews Claude's work at three points, each at a different depth. On each file edit, it runs a fast pattern match for risky calls, with no model call. At the end of each turn, meaning one round of Claude responding to a message, it runs a background model review of everything that turn changed. On each commit or push Claude makes, it runs a deeper agentic review that reads surrounding code.